Claire is finishing a grant application in which AI helped draft the background text. She intends to add a generic one-line mention wherever there is room and figures any errors in that passage aren't really hers.

The key takeaway from lesson 21 of the Claude Academy course AI Fluency for Scientists (beta) corrects both ideas. Before submitting work that AI helped with, read the AI policy of the journal or funder yourself. Disclose what that policy asks for, and put the disclosure in the place it asks for.

For Claire, that means reading her funder's policy firsthand and matching its requirements on content and location. Responsibility doesn't shift either: she is responsible for everything in the application, however it was made.